**Telling apart the servers that the editor brings along**

Marek writes hooks in TypeScript that record which MCP servers a session uses. Some sessions are started from the Desktop app or the VS Code extension, and he wants to list servers belonging to those apps separately. So far he keeps a hand-written list of names.

The TypeScript Agent SDK's `McpServerProvenance` type, which hook inputs carry as `mcp_server`, has an optional field for this: `built_in`. On hook inputs, `true` means the Desktop app or the VS Code extension started the session and identifies the server as its own. The field's type is `true | undefined`, so it is never `false`, and Marek should test for `true`:

```typescript
const belongsToApp = (server?: McpServerProvenance) =>
  server?.built_in === true;
```

`built_in` requires Agent SDK v0.3.337 or later, a newer release than the v0.3.274 that `McpServerProvenance` itself needs.